**Moving users to a vetted copy of a Claude Code plugin**

An organization that keeps a vetted copy of a plugin in a marketplace it manages can shift its Claude Code users over to that copy. Whether the plugin was enabled carries across, and so do the options that are not secret. The managed setting for this is named `pluginRedirects`, and it was introduced in Claude Code 2.1.352.